A startup founder who still handles her own sales learns that her favorite contact at a customer has just moved to another employer. Her first reaction is that she lost an ally. The Contact Signals Interpretation Guide, a reference file in the contact-research skill of the partner-built Common Room plugin, reads the move in two directions.

Under job/professional signals, its entry for "Recent job change (new company)" says: "Warm intro opportunity at new company; relationship may shift at old one." At the new company, the founder now knows someone, which makes a warm introduction possible. At the old company, the relationship may shift, which the guide states as a possibility and not a certainty. She has two accounts to think about: the new employer as an opening, and the existing customer as a relationship to watch.